**My team likes trying prompts in the Claude Console playground before shipping them. Our org has ZDR, so those test prompts are under it too, right?**

They aren't. Legacy zero data retention (Legacy ZDR), under which Anthropic generally doesn't store prompts or responses at rest after returning an API response, excludes all usage in the Claude Console. The playground is part of that exclusion, and having the arrangement on your organization doesn't change it.

What Legacy ZDR does cover is the Claude Messages API and the Token Counting API, for features marked eligible in Anthropic's feature eligibility table. If you want a test prompt handled under your agreement, send it through the Messages API using eligible features instead of typing it into the Console.